To begin a repeating, self-referential work loop in Claude Code without leaving the current session or writing an external bash loop, a user needs a command that sets it going from inside that session. In the Ralph Loop plugin, found in Anthropic's GitHub repository anthropics/claude-plugins-official, the file `plugins/ralph-loop/commands/ralph-loop.md` defines that command. It carries the description "Start Ralph Loop in current session" and is invoked as `/ralph-loop`.